**Q: One of our customers wants our app's Claude usage billed to a different Claude organization that they own. Can they just pick the new one on the approval page?**

Not while the current link is active. In Linked billing, part of the Claude Platform OAuth beta, a connection ties one of the customer's Claude organizations to the user profile that you created for them. As long as that connection exists, the approval page lists only the organization that's already linked, so the other one isn't available to choose. Switching organizations takes two moves: unlink the customer, then link them again and have the approval made for the other organization.